Nine thousand arguments, or roughly 3000 mounts, is the ceiling on how large a Linux sandbox profile can grow, because that is the most bubblewrap will parse. A profile over the ceiling produces an error when the command is wrapped, as does a command that alone exceeds the size of a single argument. Anthropic Sandbox Runtime (srt) reports both cases at wrap time on Linux, where bubblewrap is its sandboxing primitive.